Viewing and adding members of an account-level Zoom Team Chat channel can use either a plain or an admin scope, but taking members out has just one option. Per the OAuth scope reference in the Zoom plugin (`partner-built/zoom-plugin` in `anthropics/knowledge-work-plugins`), listing members takes `team_chat:read:list_members` and inviting them takes `team_chat:write:members`, each with an `:admin` variant. Removal, whether of one member or of a batch from a user's channel, is tied solely to the granular scope `team_chat:delete:member:admin`.